Thirty file reads issued in parallel within one turn produce thirty `tool_use` blocks and thirty `tool_result` blocks, yet the Claude API counts them as two positions when a cache breakpoint looks for a prior entry. Each unbroken run of either block type collapses to one. That keeps the last request's entry reachable, since the backward search stops after 20 positions. Many text or image blocks get no such treatment and can still exceed the limit, known in prompt caching as the 20-block lookback window.